The S&P Global Plugin can be used in Claude Cowork by someone with a paid Claude plan (Pro, Max, Team or Enterprise) and the Claude Desktop app for macOS or Windows. To install it, the user opens Claude Desktop, goes to the Cowork tab and clicks Customize with Plugins. In Browse Plugins the user selects Personal, clicks the plus sign "+" to add the plugin, and authenticates with S&P Global credentials when prompted.